**Splitting Cowork usage into reading, writing and reuse**

A data engineer at a logistics company, Tomasz, has one chart of Cowork cost and cannot tell whether long inputs or long answers drive it. His organization already exports Cowork events to an OpenTelemetry collector, a monitoring feature of Team and Enterprise plans that needs Claude desktop app 1.1.4173 or later for sessions on a user's computer.

The breakdown is on the `api_request` event, which Cowork logs for each API request to Claude. It has these token counts:

- `input_tokens`: the number of input tokens
- `output_tokens`: the number of output tokens
- `cache_read_tokens`: tokens read from cache
- `cache_creation_tokens`: tokens used for cache creation

Tomasz charts each attribute as its own series. That shows input beside output, and tokens read from cache beside tokens spent creating it.